**Q: I'm new to administering this. We block a label in Claude Desktop's local Microsoft 365 connector, yet Claude just told me a blocked file's name and an email's subject line. Should it be able to see those?**

Yes, names stay visible. The `sensitivityLabels` list, which holds the Microsoft Purview labels that the connector blocks, doesn't hide what items are called. With a list set, Claude can still see:

* file and attachment names in listings
* the names of OneNote notebooks and sections, even though OneNote items themselves are blocked once a list is set
* file names and email headers, such as the subject and sender, in search results

Search results do change in one way: results of a file search or a whole-mailbox search stop showing text excerpts once you set a list.